**Q: I'm new to Claude Platform. Do I pick one Anthropic tool per request, or can I use several?**

You can use several. Anthropic-provided tools are designed to work together, and you list them side by side in the `tools` array of a Claude API request. The common patterns pair tools that handle complementary stages of a workflow, where one tool gathers or discovers information and another processes it or acts on it. Web search plus code execution makes a research agent, text editor plus bash makes a coding agent, and web search plus web fetch finds candidate pages and then reads the relevant ones in full. Treat these combinations as starting points, not prescriptions, and mix them to fit your task. The memory tool, for instance, can be added to any of them.